The user's checkout stays untouched while fixes for risky option combinations are prepared. Each one arrives instead as a patch file in `fixes/`, and the report calls it unverified. A patch aimed at an unconfirmed finding carries the prefix that `SKILL.md` specifies and appears in no count. Claude follows this delivery procedure in the Configuration Interaction Audit, stage 3 of the attack-surface-analysis skill in the Claude Security plugin.